Recipes usually say what to do without saying why. A cook might wonder about the chemistry of browning rice before anything else, or about the reason vegetables go into a sofrito in a particular sequence. Questions like these work as follow-up prompts to Claude once it has digitized a handwritten recipe. Asking for a more detailed walkthrough of the whole recipe gets Claude to lay out the technique and science behind the instructions.